A film-festival submissions tool has a lead agent that delegates subtitle checks to a helper agent. The Java developer gave the helper's definition an IAM role that can reach the subtitle files, yet in delegated work the helper acts with the lead session's permissions.

This is how Claude Managed Agents on Amazon Bedrock (beta) assigns roles. Every new agent needs `execution_identity` (`executionIdentity` in Java and PHP, `ExecutionIdentity` in C# and Go), a field that Amazon Bedrock requires. It names the IAM role that the agent's sessions run as, and a session can override it by naming another role.

In a coordinator's session, subagents take the session's role rather than their own agent's role. The developer therefore grants the subtitle access to the role that the coordinator's session runs as.